Lucia has a release due and a Code session that won't begin. A card mentioning her organization's launcher appeared after her first message, so she types "hello?" and then repeats her request, hoping the problem was a passing glitch.

Retrying won't help here. Her employer runs Code sessions in Claude Desktop on 3P through a corporate launcher, its own program for starting Claude Code. When Claude Desktop shows a card because the launcher ran a Claude Code version it doesn't accept, sending another message brings the same card. That applies to `Your organization's launcher started a different Claude Code version` and to `Your organization's launcher didn't start Claude Code`. The cause lies in what the launcher runs, so Lucia should report the card's title to her administrator, along with its details, which for the first card name the accepted version or versions.